Hoping to tag a secondhand bookshop's backlog faster, a developer wants 300 agents working side by side on one job. The shop's self-hosted Claude Managed Agents server uses `store.backend: memory`, and the job is a dynamic workflow run, which starts many agents.

Two settings govern how many of those agents exist at once. `workflows.max_live_threads_per_run` covers a single run and defaults to `64`, with the other agents waiting. `workflows.max_live_threads` covers all of one session's runs together and defaults to `128`.

On the `memory` store, both settings have a maximum of `128`. The per-run value can double, but the session value is already at its ceiling, so 300 is out of range. With `store.backend: postgres`, each can go as high as `2000`. After moving to Postgres, the developer would raise both to at least `300`, since a run's agents also count toward the session total.